**An accepted protocol change that is not finished yet**

Priya maintains a gateway product, and her proposal for a new Model Context Protocol (MCP) method has been approved by the Core Maintainers. She wonders what else stands between approval and completion.

Her proposal is a Standards Track Specification Enhancement Proposal (SEP), and it introduces observable protocol behavior, so the conformance test requirement applies. It cannot reach `final` until the conformance repository at github.com/modelcontextprotocol/conformance holds three things:

1. A scenario that is tagged with the SEP number and targets the repository's draft spec-version tag.
2. A traceability file for the SEP, named `sep-NNNN.yaml`.
3. A passing run of that scenario against the SEP's reference implementation.

The same rule covers a Standards Track SEP that modifies existing observable behavior. Priya therefore needs the scenario, the file and the passing result in place before her sponsor can set `final`.